Questions at an astronomy club's chatbot range from moon phases to orbital mechanics, so its volunteer developer wants Claude Sonnet 5.5 to judge for itself how much to reason. Having seen the word "adaptive," she plans to send it as the effort value.

That puts the word in the wrong control. `adaptive` is a thinking mode, the one in which Claude determines when and how much to think. It is not an effort level and should not be passed as `effort`. Claude Sonnet 5.5 supports five levels: `low`, `medium`, `high`, `xhigh` and `max`.

Adaptive thinking is already the default on Claude Sonnet 5.5, so she only has to pick a real level to steer it. In a Claude Messages API call from the Python SDK:

```python
output_config={"effort": "medium"}
```